**I'm porting Claude Managed Agents code from Python to Go, and a colleague works in TypeScript. How much do the method names change?**

Every Managed Agents resource lives under the beta namespace. Python and TypeScript reach it as `client.beta.*` and use the same method names. Go capitalizes the path to `client.Beta.*` and renames two common verbs: `create` turns into `New`, and `retrieve` turns into `Get`.

| Python / TypeScript | Go |
| --- | --- |
| `client.beta.agents.create` | `client.Beta.Agents.New` |
| `client.beta.agents.retrieve` | `client.Beta.Agents.Get` |
| `client.beta.agents.update` | `client.Beta.Agents.Update` |

Two spellings need extra care. Go names the event streaming method `StreamEvents`, and TypeScript writes the deployment runs resource as `deploymentRuns` where Python has `deployment_runs`.